Getting a very long Claude reply as one finished object, with no event-handling code and no HTTP timeout, is possible in the Anthropic SDK. Server-sent events keep the connection alive while the response is produced, and the SDK gathers them into a `Message` that is the same as what `client.messages.create()` would return. The pieces involved are the streaming call and the message-accumulation helper. The SDK requires streaming for Messages API requests whose `max_tokens` value is large.